**Questions and answers on what the Firecrawl plugin covers**

*What kinds of information does Firecrawl help a Claude user find?*
According to its Claude marketplace listing, the plugin helps with web search, with extracting page and document content, and with discovering structured data providers. The same description says it helps users research developer documentation and scientific papers.

*Is it limited to one page at a time?*
No. Multi-page crawls are among the features that the listing says Firecrawl also supports, alongside browser interactions.

*Can it watch a site or report on an account?*
The listing names website change monitoring as a supported feature, and it names account credit-usage checks as another. Structured research jobs are supported as well.

*How many tools does the plugin list, and what are they called?*
There are 13 tools, which are the named functions included with the plugin. In the marketplace's order they are `firecrawl_developer_search`, `firecrawl_research_inspect_paper`, `firecrawl_research_read_paper`, `firecrawl_research_related_papers`, `firecrawl_research_search_papers`, `firecrawl_search`, `firecrawl_find_tools`, `firecrawl_scrape`, `firecrawl_search_feedback`, `firecrawl_gov_search`, `firecrawl_agent`, `firecrawl_agent_status` and `firecrawl_agent_activity`.

*Which of those are agent tools?*
Three have "agent" in their names. They are the final three on the list: `firecrawl_agent`, `firecrawl_agent_status` and `firecrawl_agent_activity`.

*Does the listing match each feature to a tool?*
It does not. The features appear in a short prose description and the tools appear as a separate list of names, with no statement of which tool performs which feature.